The parameters `api_key_ids[]` and `workspace_ids[]` accept IDs and are repeated once per ID on `/v1/organizations/usage_report/messages`. They filter usage by API key and by workspace in Claude Platform's legacy Usage and Cost API for Claude Console organizations:

```bash
curl "https://api.anthropic.com/v1/organizations/usage_report/messages?\
starting_at=2025-01-01T00:00:00Z&\
ending_at=2025-01-08T00:00:00Z&\
api_key_ids[]=apikey_01Rj2N8SVvo6BePZj99NhmiT&\
api_key_ids[]=apikey_01ABC123DEF456GHI789JKL&\
workspace_ids[]=wrkspc_01JwQvzr7rXLA5AGx3HKfFUJ&\
workspace_ids[]=wrkspc_01XYZ789ABC123DEF456MNO&\
bucket_width=1d" \
  -H "anthropic-version: 2026-10-21" \
  -H "x-api-key: $ANTHROPIC_ADMIN_KEY"
```

The List API Keys endpoint supplies key IDs. Workspace IDs come from the List Workspaces endpoint or the Claude Console. New integrations should choose the Usage and Cost Analytics API (beta).